Spend limits in linked billing, the beta Claude Console feature for paying Anthropic directly for a third-party app's Claude usage, are monthly and optional. The one exception is an app in testing, which needs a limit of $50 or less. A limit is a whole US dollar amount from $1 upward, or $0 to refuse every request from the app. After the limit is reached, that app's requests are refused until the limit is raised or the month resets on the 1st (UTC).